# Decision guide: customizing Claude Code self-hosted runners

Operators of Claude Code self-hosted environments (public beta, Team and Enterprise plans) face two separate choices: where per-session setup code lives, and how runners come into existence. A runner is the process on your infrastructure that executes cloud sessions.

## `command` hook or `--exec-path`?

Both replace the runner's built-in launch of Claude Code with your own executable.

- **Pick the `command` lifecycle hook** when you want all customization in a single hooks directory. It runs after checkout whenever a session starts or resumes, and it sees the same environment that a wrapper script sees.
- **Pick `--exec-path`** when the wrapper script is stored somewhere else.
- **Avoid configuring both.** The flag wins, and the `command` hook is ignored.

Whichever you use, finish by `exec`-ing into `"$CLAUDE_RUNNER_CLAUDE_BIN"`, the runner's own binary. Launching a `claude` found on the PATH defeats version pinning.

## Fixed fleet or on-demand runners?

- **A fixed fleet** places the environment secret on every runner host, and those same hosts run user sessions.
- **On-demand runners** boot one runner for each session. A stateless orchestrator subcommand polls Anthropic for spawn requests, one per session waiting in the queue without an available runner, and calls your `spawn-runner` hook for each. The hook creates the workload, for example a Nomad dispatch, an EC2 instance or a Kubernetes Job.

Choose on-demand runners when you want the environment secret kept away from user sessions. That benefit depends on placement: the hook has to start each runner on a host other than the orchestrator's, so that only the orchestrator host holds the secret. Each new runner then registers with a single-use work order that is good for exactly one registration and expires afterward.